**Troubleshooting refusals in Claude Message Batches**

These entries cover retrying refused batch requests, a pattern supported for `claude-haiku-5-5`, `claude-sonnet-5-5`, `claude-sonnet-5-6`, `claude-opus-5`, `claude-opus-5-5`, `claude-opus-5-6`, `claude-fable-5`, `claude-fable-5-1`, `claude-fable-5-2`, `claude-mythos-5`, `claude-mythos-5-1` and `claude-mythos-5-2`. A refusal is a request that a safety classifier declined.

**Every result says `succeeded`, yet some requests were declined.** That is how batches report refusals. The type stays `succeeded`, and the stop reason is `refusal`. In the Python SDK, test both on each entry from `client.messages.batches.results(batch_id)`:

```python
for entry in client.messages.batches.results(batch_id):
    result = entry.result
    if result.type == "succeeded" and result.message.stop_reason == "refusal":
        print(entry.custom_id)
```

**Refused requests were never tried on a different model.** Server-side fallback is not available for batches. Collect the refused requests yourself and submit them to another model.

**The retry was charged for a cache write.** This is expected. A batch refusal has no fallback credit token, so any prompt cache the retry writes again is paid for.

**It is unclear what to change when copying a request to the second model.** Go through the request's settings and confirm that they fit the model you are switching to. Thinking blocks are not among the things to remove, and they may be left in the history.